**Q: My MCP server is shutting down with listeners still attached. Can it just go quiet, or does it owe clients a signal?**

It owes them a signal, and the form depends on the transport. Under SEP-2575 ("Make MCP Stateless", a Final Model Context Protocol proposal created 2025-06-18), a server that tears down a `subscriptions/listen` subscription MUST close the SSE stream on HTTP. On STDIO it MUST send `notifications/cancelled` referencing the subscription's request ID, which is the JSON-RPC ID of the original listen request. Shutdown is one example, and the rule covers server-initiated teardown generally. For authoritative requirements, including changes after the SEP was finalized, use the current MCP specification.